# Worked example: two commands in one Claude Code plugin manifest

A team builds a Claude Code plugin for deployments and wants two commands. The status command is long enough for its own Markdown file, and the second is a single sentence. The object map form of `commands` in `.claude-plugin/plugin.json` handles both:

```json
{
  "name": "deploy-tools",
  "commands": {
    "status": {
      "source": "./commands/status.md",
      "description": "Show the current deployment status",
      "argumentHint": "[env]"
    },
    "about": { "content": "Explain what this plugin provides." }
  }
}
```

Start with `name`. It is the plugin identifier, written in kebab-case, and Claude Code namespaces every component under it. The value `Deploy Tools` would not work there because spaces are forbidden, as are `@`, `:`, path separators, control characters, bidirectional-formatting characters, and an empty string.

Each key in the map becomes the part of the command name after that prefix. Users run `/deploy-tools:status` and `/deploy-tools:about`.

The body of a command comes from one of two fields. `status` uses `source`, a path relative to the plugin root that points at the Markdown file. `about` uses `content`, which holds the Markdown inline. Adding `content` to `status`, or deleting it from `about`, would fail validation, since an entry has to set exactly one of the pair.

Four more fields are optional. The example uses `description`, the text shown for the command, and `argumentHint`, which appears after the command name. The other two are `model`, a string giving the command's default model, and `allowedTools`, an array of strings naming tools the command may use without prompting.

The map isn't the only form. `commands` also takes one path or an array of paths, each naming a flat `.md` command file or a directory.